To back up its agent's saved notes, a craft brewery's batch-tracking app lists all of them and then fetches each one separately to get the text. With hundreds of notes, the backup makes hundreds of requests.

In Claude Managed Agents (beta), those notes are memories, the text documents inside a persistent memory store. Memory list endpoints accept a `view` parameter, `"basic"` or `"full"`, that controls whether `content` is populated. Listing with `full` brings the text along:

```http
GET /v1/memory_stores/{memory_store_id}/memories?view=full
anthropic-beta: agent-memory-2026-07-22
```

A job that doesn't need the text, such as counting notes, can ask for `basic`.

Reading a single memory needs no such setting. GetMemory (`GET /v1/memory_stores/{memory_store_id}/memories/{memory_id}`, SDK method `retrieve`) defaults to `view="full"`, so it returns `content` without being asked.